A tabletop role-playing companion saves each campaign chat, including the model's reasoning. To keep requests tidy, it trims old messages and swaps its tool list between scenes. The studio also plans to resume saved campaigns from a new publisher's account.

Both habits matter on Claude Haiku 5.5, because the app sends thinking blocks (the content blocks holding the model's reasoning) back in later Messages API requests.

First, the conversation should stay append-only. Between requests in one conversation, `system`, `tools` and earlier `messages` remain unchanged, and new turns go on the end. A scene change can be announced in a new user message, leaving the history untouched.

Second, a stored conversation should be replayed through the account that produced it. Campaigns recorded under the studio's account should keep running through that account and should not be replayed through the publisher's.